Yusuf's disk-usage tool reads the machine-readable list of Claude Code plugin sources and measures each cached folder. It crashed on one entry, his organization's library on claude.ai, because the folder path was missing.

That entry is correct. In the output of this command, each marketplace (a place plugins are installed from) normally has an `installLocation` field giving where Claude Code cached it:

```bash
claude plugin marketplace list --json
```

An added claude.ai marketplace has no local clone. Its entry carries its claude.ai identifiers, `marketplaceId` and `organizationUuid`, in place of `installLocation`. It also carries `status`, and it includes `scope` when one is recorded.

Yusuf changes the tool to skip measurement when `installLocation` is absent, to identify such entries by `marketplaceId` and `organizationUuid`, and to treat `scope` as optional.